Claude's access, a page found under Claude Tag in Organization settings, is where an admin sets up read-only GitHub access for Claude Tag. The full path is Organization settings > Claude Tag > Claude's access. Once there, the admin chooses Read-only for the GitHub repository in question, which lets people in Slack ask Claude about that repository without letting Claude change it.